A mobile game producer needs one "typical" number for each column of a player spreadsheet: age, session length, favorite game mode and revenue per user. The statistical-analysis skill in Anthropic's Data Analyst plugin chooses the measure of center according to the kind of data. For a symmetric distribution with no outliers it uses the mean, the most efficient estimator. Skewed data gets the median, which is robust to outliers. Categorical or ordinal data, like favorite game mode, gets the mode, the only option for non-numeric values. Revenue per user is the skill's own example of highly skewed data with outliers, and there it reports both the median and the mean, because the gap between them shows the skew. For age and session length, the choice depends on whether each distribution turns out symmetric or skewed.